**Does zero data retention cover Managed Agents sessions that use MCP servers?**

*I assumed every Claude Platform feature qualifies for ZDR, so MCP sessions leave nothing behind. Correct?*

That assumption doesn't hold. Claude Managed Agents (beta) is not eligible for zero data retention (ZDR), and that includes its MCP connector, the feature that attaches Model Context Protocol servers to an agent. A single exception exists: self-hosted Managed Agents under Legacy ZDR.

Sessions in Claude Managed Agents are stateful resources. A session's transcript persists until you delete it, so removing a transcript is an action you take yourself.